**Three tiers means three lesson plans from `k12-lesson-differentiation`, one per level?**

It does not. For science, Rule R1 (Output structure) of the skill's reference in anthropics/k12-teacher-skills reads: "1 integrated teacher-facing lesson plan + 3 pure student-ready worksheets. NEVER 3 separate per-level lesson plans." The teacher therefore receives four documents, with one plan covering the Below, At and Above tiers together and three worksheets meant purely for students.

R1 also rules out a second arrangement. Claude is told not to produce 3 documents that each mix teacher notes and student tasks.